**Reference table: grants and their reversals in the compliance activity feed**

Many permissions in Claude Code's Slack integration and in artifacts can be given and later taken back. When you filter the Compliance API endpoint GET `/v1/compliance/activities` by `activity_types[]`, include both sides of a pair, or you will see access being granted and never ending.

| What is granted | Grant | Reversal |
|---|---|---|
| A Claude Code agent becomes the dedicated agent of a Slack channel or workspace | `ccr_agent_slack_binding_created` | `ccr_agent_slack_binding_deleted` |
| An agent may read or write in an additional Slack channel beyond its assigned one | `ccr_agent_slack_access_scope_created` | `ccr_agent_slack_access_scope_deleted` |
| A member manages the Claude-in-Slack configuration of one channel, assigned by an org owner or admin | `ccr_channel_manager_added` | `ccr_channel_manager_removed` |
| One artifact may be shared outside the organization by link | `claude_artifact_external_sharing_permission_updated` | the same type |
| A member's approved connector calls run with their access when others view an artifact | `claude_artifact_connector_share_created` | `claude_artifact_connector_share_revoked` |

Three remarks go with the table.

First, a binding and an access scope are different things. The binding is the agent's assignment, and the scope extends its reach to a further channel. Neither is the same as `ccr_slack_channel_joined`, which records Claude's Slack app joining a public channel at an organization administrator's request.

Second, the external sharing row uses one type for both directions. It applies when an organization admin allows a single artifact to be shared by link while the organization-wide external sharing setting is off, or revokes that permission.

Third, the connector row describes Live sharing, which works as the organization's sharing settings allow and can save results in the artifact. Such a share can stop working without a revocation record.